To see Anthropic actually calling your AWS KMS key, look at your cloud provider rather than at the confirmation message in the Claude Console. With customer-managed encryption keys (CMEK) on Claude Platform, those calls become visible once the key attached to the workspace has taken effect. The place where they're recorded is the cloud provider's audit log.